When Vault Agent or a similar process already keeps a fresh Vault token in a file, a self-hosted Claude Managed Agents server can use that file for its HashiCorp Vault login. Point `secret_store.token_file` at the path. Its environment variable is `CMA_SECRET_STORE__TOKEN_FILE`, and it applies only with `secret_store.type: hashicorp_vault`. Don't configure `kubernetes` or `approle` next to it, because the configuration must contain a single login method, no more and no fewer.